A dog groomer finishes describing her business and asks where her answers go. She also has older notes saved from earlier sessions and does not want them overwritten.

The smb-onboard skill in Anthropic's Small Business plugin tells Claude to write the owner profile to the Cowork session memory directory, under one fixed heading:

```markdown
## Business context
```

The heading must not be renamed, and the field names beneath it must not be changed. The reason is mechanical: every other skill reads this part of the file by heading match, so the skills depend on finding that exact text.

Her earlier notes are covered by a second rule. If a memory file already exists, Claude is to append or update only the `## Business context` section and leave all other content untouched.